**Q: I found a couple of write-ups on upgrading the Anthropic Python library to v1, and they don't quite agree. Which should I believe?**

Go to the `anthropic` Python SDK's own repository and open `MIGRATION.md`. That file is the authoritative change list for the 0.x to 1.x upgrade, and when another guide contradicts it, `MIGRATION.md` wins.

For orientation before you read it, the headline changes in 1.x are the removal of long-deprecated surface, the move of the HTTP layer from `httpx` to its maintained fork `httpx2`, and a minimum of Python 3.10. Once 1.x is installed, `pyright` or `mypy` output gives you a useful cross-check against your own code.